If Anthropic wrote a tool's schema but your own code has to carry out each call, Claude Platform classes it as a client tool; memory is one example. If the work happens on Anthropic's infrastructure instead, as with web fetch, it is a server tool. The distinction does not change where the declaration goes: one `tools` array in the request can list server tools, client tools and tools you define yourself side by side.